Before letting Claude Code run a third-party build script on his work machine, Viktor wants to know what commands can reach. He is mainly curious whether the files holding his logins are readable. So far he has tried to work it out by reading his settings line by line.

The `/sandbox` command answers this more directly. Claude Code 2.1.361 (January 6, 2027) improved `/sandbox` in two ways: it says when files are open to commands, and it names the login files that commands can read.

Viktor types the command in his session before starting the build:

```text
/sandbox
```

If a login file appears by name, commands can read it, and he can decide whether to run the script under those settings.